To win budget and sponsorship for a next wave of AI work, a pilot team shows its steering committee how the metrics compare with the baselines captured in the first month. Headline numbers are not the whole review, since the post-mortem should also examine workarounds, surprises and patterns of adoption. Anthropic schedules both steps for Days 61–90, the "Scale" phase of the roadmap in its Enterprise AI Transformation Guide for Life Sciences.